**Q: Our container image is still on Python 3.10, and the `anthropic` package was pinned ages ago. Since `match` statements work on it, I'm guessing the reference loop for custom tools in Claude Managed Agents will run fine?**

Python 3.10 falls short. The reference custom tool loop, the `async` client that reconnects, restarts and retries failed sends against the beta sessions API, has two requirements:

- Python 3.11 or later
- the `anthropic` package at version 2.19.0 or later

Move the image to 3.11 or newer and check your pin. The package minimum is 2.19.0 because that was the first version with permission policies on custom tools. This command installs a version that qualifies:

```bash
pip install "anthropic>=2.19.0"
```